Whether a key alone is enough for organization-level Terraform work on the Claude API depends on the resource types in the configuration. Consider the main organization types in the `anthropics/anthropic` provider (beta). A configuration that declares service accounts, federation issuers or federation rules needs an `org:admin` login or federation profile. One limited to workspaces, workspace members and external keys falls within what an Admin API key covers.